**Q: How does the egress check decide the Agent Proxy is OK? Is an open port enough?**

An open port isn't enough. The proxy must answer with a trusted certificate. `egress-check.sh`, which tests the egress rule on Claude Code runners that use the self-hosted Agent Proxy (public beta), runs `openssl s_client` against `PROXY_HOST:PROXY_PORT` with `-verify_return_error`. It picks `-verify_hostname` when `PROXY_HOST` is a host name and `-verify_ip` when it's an IP address:

```bash
case "$PROXY_HOST" in *[!0-9.]*) verify=-verify_hostname ;; *) verify=-verify_ip ;; esac
if timeout 10 openssl s_client -connect "$PROXY_HOST:$PROXY_PORT" "$verify" "$PROXY_HOST" \
  -verify_return_error -brief </dev/null >/dev/null 2>&1
then result PASS 'proxy answers with a trusted certificate'; else result FAIL 'proxy check failed'; fi
```

The `result` helper prints the `PASS` or `FAIL` line.